**Q: I'm new to SDK work. If the API sends back a type or field the Anthropic Ruby SDK hasn't seen before, is it acceptable for my code in the SDK to raise an error?**

Not under the repository's review rules. REVIEW.md, the code review instructions in anthropics/anthropic-sdk-ruby, tells reviewers to report as Important any "Code that fails on an enum member, union variant or field this version does not know".

Three kinds of unfamiliar value are named there: an enum member, a union variant and a field. Code that fails when it meets one of them that the current SDK version doesn't know gets reported as Important, on the same list that reviewers apply in addition to functional bugs.